A backend developer missed one of Anthropic's hands-on coding events. A colleague described an exercise about building an on-call agent, and she wants to find the files and learn whether she can send in a fix if something breaks.

The exercise is "Ship Your First Managed Agent". It lives in the `ship-your-first-managed-agent/` directory of Anthropic's GitHub repository anthropics/cwc-workshops, which collects materials from Anthropic-run Code with Claude workshops. She can fetch it with:

```bash
git clone https://github.com/anthropics/cwc-workshops
cd cwc-workshops/ship-your-first-managed-agent
```

Sending in a fix is not an option. The directory's README labels it a workshop sample that is "Not maintained and not accepting contributions", and the repository as a whole carries the same notice. Any change she makes stays in her own copy.